A goal-based loop in Claude Code is run with the `/goal` command. A manual prompt given in real time triggers it, and it stops either when the goal is achieved or when a maximum number of turns is reached. The Claude Code team considers it best for tasks that have verifiable exit criteria. Usage is managed by setting specific completion criteria and explicit turn caps, such as "stop after 5 tries."